Fatima administers her company's chat workspace. She has invited the assistant and been told that repository access is granted, but she wants proof before any scheduled jobs are set up.

Phase 4 (Install) of the `oncall-setup` skill in Anthropic's oncall-kit defines that proof. From the Slack channel itself, she asks:

```
@Claude what can you access from this channel?
```

She then has Claude read `ONCALL.md`, the team's on-call policy file, back to her. If it can't read the repo, setup stops. The skill's reason is that pasting routines against a repo the channel can't reach fails silently. Once the check passes, the "channel connectivity: unverified" gap is cleared from `STACK.md`, the generated file that maps capabilities such as the pager or log store to the team's connected tools.